Having MCP tool search off by default doesn't keep the `anthropic-beta` header free of extra values in Claude Desktop on 3P. Starting with version 19.28495.1, a session on a newer model such as Claude Sonnet 5.5 includes the per-turn control value there, both on those deployments and on most LLM gateway deployments. Its exact text is `per-turn-control-2026-07-01`, and setting the `toolSearchEnabled` key to `false` stops sessions from sending it.